An operations administrator at a payroll software company added @Claude to the escalations channel and hoped new posts would get sorted. The team now wants each escalation handled on arrival, without an agent having to remember to call Claude into every thread.

Claude Tag does this once three things are in place:

1. The team's ticketing tool is connected. Part of triage is matching an escalation to earlier tickets.
2. Claude Tag has been given triage as a standing responsibility, meaning an ongoing job, assigned in a message sent once in the channel.
3. Proactive replies are on for the channel, so Claude triages each escalation without being tagged.

With all three done, Claude sets a severity and an owner on each new escalation in its thread. It also drafts a first response, which an agent reviews and sends.